# Timeline of One Build in the Long-Horizon Coding Agent Demo

This timeline follows a single GitHub issue through anthropics/riv2025-long-horizon-coding-agent-demo, an archived demo in which an agent on AWS Bedrock AgentCore builds a full-stack application.

1. **Reaction.** An issue describing the work receives a reaction.
2. **Detection.** The workflow `issue-poller.yml`, scheduled by cron every 5 minutes, finds approved issues and triggers the agent builder.
3. **Invocation.** `agent-builder.yml` starts on a `workflow_dispatch` event from the poller. It acquires a lock and invokes a Bedrock AgentCore session.
4. **Setup.** `bedrock_entrypoint.py` clones the repository and resolves the configuration.
5. **Session.** `claude_code.py`, the wrapper around the Claude SDK, runs the agent session, and Claude begins building the app.
6. **First commit.** According to the project's CLAUDE.md, this takes 20 to 30 minutes, since the agent builds up a large batch of files before committing. The configured model in its notes of 2026-02-26 is `us.anthropic.claude-opus-4-6-v1`.
7. **Pushes.** After commits exist on the `agent-runtime` branch, a background push loop and a post-commit hook handle pushing them.
8. **Preview.** A push to `agent-runtime` triggers `deploy-preview.yml`, which builds the generated app and deploys it to CloudFront.

Several supporting files serve these stages. `src/git_operations.py` contains the commit and push logic, including the periodic commits to `agent-runtime`. `src/github_integration.py` wraps the GitHub API to post comments, manage labels, upload screenshots and create or update issues. Heartbeat metrics for health monitoring come from `src/cloudwatch_metrics.py`. The ECR, S3 bucket, CloudFront distribution and IAM role definitions sit in the CDK stack `infrastructure/lib/claude-code-stack.ts`, while the `Makefile` collects the management commands, among them `launch`, `reset`, `deploy-infra` and `show-config`.